# From Usage Examples to a Skill Directory: Steps 2 to 4 in Order

The skill-creator skill, shipped in the financial-analysis vertical plugin of Anthropic's financial-services repository, lays out six steps for making a skill, a package that gives Claude specialized knowledge, workflows and tools. The middle of that sequence runs as follows.

**Step 2, plan.** The author arrives with concrete examples of how the skill will be used. For each example, the author considers how it would be executed from scratch and then identifies the scripts, references and assets that would be helpful when the workflow is repeated. What comes out is a list of reusable resources.

**Step 3, initialize.** The skill is now created. If it is new, `init_skill.py` is always run:

```bash
scripts/init_skill.py <skill-name> --path <output-directory>
```

The only case for skipping this step is a skill that already exists and needs iteration or packaging, in which case work continues with the next step. After a run, the specified path holds the skill directory. Inside it are a SKILL.md template with proper frontmatter and TODO placeholders, plus example `scripts/`, `references/` and `assets/` directories, each with example files to customize or delete.

**Step 4, edit.** Design-pattern guides are available according to what the skill needs. A skill with a multi-step process is served by `references/workflows.md`, which treats sequential workflows and conditional logic. A skill with a specific output format or quality standard is served by `references/output-patterns.md`, which treats template and example patterns.

Packaging with `package_skill.py` (Step 5) and iteration based on real usage (Step 6) follow.